**`client.beta.files.download` and `client.beta.files.retrieve_metadata`**

`download` and `retrieve_metadata` are two separate beta methods in the Anthropic Python SDK, and both take a `file_id`. `client.beta.files.download(file_id)` fetches a file's content through GET /v1/files/{file_id}/content and returns a `BinaryAPIResponse`. `client.beta.files.retrieve_metadata(file_id)` fetches the file's metadata through GET /v1/files/{file_id} and returns a `BetaFileMetadata`. The paths differ by the trailing /content segment. Here `client` is an SDK client instance.

```python
content = client.beta.files.download(file_id)
metadata = client.beta.files.retrieve_metadata(file_id)
```